**Claude apps gateway and the renamed Claude Desktop keys**

A Claude apps gateway can serve an organization's settings for Claude Desktop on 3P (third-party deployments). In that setup, write the six renamed managed-configuration keys under their earlier names, for example `coworkEgressAllowedHosts` rather than `allowedEgressHosts`. The reason is that the gateway passes a newer name on without checking its value. The earlier names have no end date, and Claude Desktop 19.28495.0 and later still read them.